A policy engine, meaning your own authorization service that controls access in place of the built-in roles, allows or denies named actions in self-hosted Claude Managed Agents. Release 0.20.0 renames some of those actions and splits others into narrower ones. A deny rule that lists an old name doesn't deny the action under its new name. As a result, rules written for the old names can grant more access than you intend, and they can do so silently. Update the service before upgrading the servers.